A prescriptive tool `description` in the Claude API tells Claude when to call the tool as well as what the tool does. One example of such wording is "Call this when the user asks about current prices or recent events". Statements of this kind are called trigger conditions. They matter on recent Claude Opus models, which reach for tools more conservatively: there, trigger conditions measurably raise the should-call rate, the rate at which Claude calls a tool that it should call.